The chief technology officer at a regional bank has watched three small AI pilots succeed in demos and then stall, because none of them was built to pass the bank's review for live use. She wants reading material about getting to production.

Anthropic's financial services guide to building autonomous AI agents is written for that position. Its intended readers are financial institutions ready to move beyond AI experiments to production-scale deployments that meet their compliance, security and performance standards. The guide sets out to demonstrate how to build secure, scalable AI agents from two parts. Claude, Anthropic's family of models, is what the agents are built with. Amazon Bedrock's fully managed generative AI infrastructure is where they are deployed. For the CTO, this means the guide addresses one specific pairing, Claude running through Amazon Bedrock.